Running without compaction cost the most among four settings that Anthropic compared on Claude Haiku 5.5 on October 21, 2026. Compaction summarizes a Messages API conversation once its prompt reaches a token trigger. A cached 45-request session cost $0.729 USD with it off, $0.272 USD at the default trigger of 150,000 tokens, and $0.075 USD at 50,000, the lowest trigger allowed. One limit applies to these numbers: the conversation was filler text with one-word replies, so each summary was only 184 to 640 output tokens.